**Liability when a Claude-generated legal summary contains an error**

*What if a summary is wrong and a client relies on it?*

Errors in summaries generated with Claude could lead to legal liability for your organization or for your clients, so understand those legal implications when you deploy a legal summarization solution to production. Provide disclaimers or legal notices that make two points clear: the summaries are generated by AI, and they should be reviewed by legal professionals. As an illustration, a notice shown with a contract summary might read, "This summary was generated by AI and should be reviewed by a legal professional." Both halves belong in the notice, the statement of AI origin and the call for professional review.